A market-research service runs long agent jobs overnight on Claude Managed Agents. Some mornings a job is marked finished although its report is half written, and the logs show no exception. The Python worker treats the end of its `for event in stream` loop as proof that the agent is done.

That assumption is the bug. The event stream opened by `client.beta.sessions.events.stream(session_id=session.id)` in the Anthropic Python SDK can fail, and it can also end with no error before the agent's turn is over. A loop that runs out of events therefore says nothing about completion.

The worker should reconnect until it reads the status event that ends the turn. That event is `session.status_terminated`, or `session.status_idle` with a `stop_reason.type` other than `requires_action`. Only after reading one of these should the worker stop reconnecting and record the turn as over.